**Do I have to set anything up before I start a Claude Managed Agents session, or can I just point it at an agent?**

You need an environment first. Creating a session in Claude Managed Agents (beta) requires an `environment_id`, which identifies the environment that the session's container is built from. An environment is a reusable configuration template, so you can create it once and pass its ID to many sessions. In the TypeScript SDK:

```ts
const env = await client.beta.environments.create({
  name: "my_env",
  config: {
    type: "cloud",
    networking: { type: "limited", allow_package_managers: true, allow_mcp_servers: true },
  },
});
```

The SDK adds `managed-agents-2026-04-01` for you. Supply this environment's ID as `environment_id` when you create the session.